**How serious is a hosting problem with a Server Card?**

Serving a Server Card, the static JSON description of a remote MCP server, over plain HTTP misses a recommendation, as does a wrong media type or a different `Cache-Control` value. A schema error or an absent CORS header misses a requirement. The MCP Inspector's hosting checks, in the web client since version 2.21.0, base these grades on the ext-server-card discovery guidance and turn to the `sep-2127-server-card` conformance scenario where the guidance leaves things open. Missed recommendations are reported as warnings, and missed requirements as failures.